**Q: If I turn on CloudTrail, do I get a record of everything my team does with Claude Platform on AWS, including clicks in the Claude Console?**

Not quite everything. Claude Platform on AWS, the Anthropic-operated Claude API accessed through your AWS account, sends API traffic through an AWS gateway. AWS CloudTrail can capture all requests that pass through that gateway. Some Claude Console pages, though, send their requests straight to Anthropic, and CloudTrail has no way to record those.

Coverage therefore depends on the route a request takes. A gateway request can be logged, and a Console request that bypasses the gateway can't. The Claude Console's list of available pages has a **Through AWS gateway** indicator, and pages marked **No** fall outside CloudTrail's reach.